Judging whether a business model's assumptions are optimistic, realistic or pessimistic is a task that a consultant can hand to Crunched, which returns rationales and verifiable source links with its assessment. Private equity associates can likewise upload an information memorandum to produce a case-specific LBO (leveraged buyout) model before a first meeting. According to Anthropic's case study, the Claude-based Excel analyst supports this work by drawing on PDFs, images, the web, third-party financial data providers and databases specific to each customer.